**I stripped `remaining` from the task budget on the summarize call, and it succeeded. The very next normal turn returned a 400. What did I miss?**

The restriction extends past the summarize call. With Claude's on-demand compaction (beta, header `compact-2026-09-04`), sending `output_config.task_budget.remaining` returns a 400 error in two situations: on the request that has the `compaction` parameter, and on any request that carries the `compaction` block it returned.

Your next turn opened with that block, so putting `remaining` back triggered the error. Leave the field unset for as long as the block is in `messages`.

The same applies if you compact with the SDK tool runner. The runner passes your task budget along unchanged, so a `remaining` value set on it makes the compaction request fail with a 400.